**Q: We already automate plenty of individual tasks with AI. Why would it matter whether an agent handles a whole process instead?**

Anthropic's 2026 State of AI Agents Report argues that the move from task automation to process orchestration, meaning agents that carry work through several stages or across several functions, is a fundamentally different use case with a different value proposition. In the report's view, organizations that master multi-stage and cross-functional agent deployments can gain advantages in speed, consistency and scale that simple automation can't provide. It describes this as the point where AI moves "from incremental efficiency gains to enabling new ways of working." The report found that 16% of organizations had progressed to cross-functional or end-to-end processes spanning multiple teams or business functions.